**I'm planning a tool for Zoom webinars that processes each person's audio and video separately. Will Realtime Media Streams give me a stream for everyone, attendees included?**

You can't count on that for attendees. The quickstart for Realtime Media Streams (RTMS) in the partner-built Zoom plugin for Claude separates the two webinar roles. Panelists have full audio and video streams. Attendee streams may not be available individually. A design that needs one stream per person is therefore covered for panelists, while the same access for attendees isn't assured.